# Worked Example: Two Reads, One Set of Flags and a Saved Portfolio

This example applies the fund-health rules of Claude for Financial Advisors, Anthropic's plugin of advisor workflows for Claude Cowork. The rules sit in `partials/rules/fund-health.md` in the repository anthropics/claude-for-financial-advisors. Fund health means the health flags and fund ideas that a connected platform returns about a portfolio's holdings.

**The situation.** An advisor runs one of the plugin's skills for a client. An earlier run read its figures from a portfolio saved on the platform, and the client's holdings have changed since then. In today's run, the platform's fund-health read flags one fund, and a further read of concentration and flagged issues flags a second.

**Today's holdings.** The rules forbid Claude from overwriting the older saved portfolio, updating it or writing today's holdings into it. Claude is to save a new portfolio instead. The older one is the record of what the earlier run's figures, its fund health included, were computed against.

**The second flag.** Although it came back from the further read, it does not belong in that read's own write-up. The rules send it to the place where the skill puts fund health, which is the same place the first flag goes.

**The presentation.** Both flags are the platform's finding about the holdings as they stand, so the rules have Claude attribute them to the platform. Each flag gets a † mark. One line beneath says that the platform flagged it and that it is not a recommendation.

The run ends with both flags together and attributed, a newly saved portfolio for today, and the earlier saved portfolio unchanged.